**Q: I keep seeing something called Brand Voice in the Claude marketplace. What is it, exactly?**

Brand Voice is a plugin listed in the Claude marketplace on claude.com. Its listing describes three jobs. First, it discovers a company's brand voice from documents and conversations that already exist. Second, it generates enforceable guidelines for that voice. Third, it validates AI-generated content against the tone and positioning that the company has established. The listing sums this up by saying that the plugin turns scattered brand materials into enforceable AI guardrails automatically.